An infrastructure engineer runs a scheduled script that checks whether her organization's externally held key is still working. She would rather be notified when it fails and when it comes back.

Webhook events, which are notifications sent to an endpoint, fit that need, and the Anthropic CLI (`ant`) supports them. Version 1.44.0 (2026-10-20) added org webhook endpoints and user profile enforcement events. Version 2.11.0 (2026-11-17) added webhook events for external key failure and recovery, the two moments that her script polls for. A CLI at 2.11.0 or later includes both sets of additions.

Version 2.11.0 had one other feature: support for the `billing_policy` request parameter. That support was added in beta, which a teammate who wants to send the parameter should keep in mind.